`RecordingStatus` is the Zoom Video SDK type that reports the state of a cloud recording. The Windows example in the partner-built Zoom plugin in Anthropic's `knowledge-work-plugins` repository handles five of its values by name: `RecordingStatus_Start`, `RecordingStatus_Stop`, `RecordingStatus_Pause`, `RecordingStatus_Connecting` and `RecordingStatus_DiskFull`. The last one means that recording stopped because the disk is full:

```cpp
case RecordingStatus_DiskFull:
    std::cout << "Recording stopped - disk full!" << std::endl;
    m_isRecording = false;
    break;
```

Here `m_isRecording` is the example's flag for an active recording.